**Q: I'm on the paid Anthropic API and just learned I can't get individual requests deleted on demand. So where do I find out how that data is kept?**

Look at Anthropic's information on its data retention practices. You are right about the starting point: ad hoc deletion, the one-off removal of specific data on request, is not supported for paid API customers. Anthropic's Privacy Center points those customers to its separate retention information, which describes how data sent via the Anthropic API is kept.

Retention and training are different questions, so keep them apart as you read. On training, the position is that Anthropic does not use API data for it, unless your agreement with Anthropic says something different.